A machine learning lead likes trying new agent features as soon as they come out. Her finance partner has a different wish: the spending should stay on the company's AWS bill and count against what it has already committed to AWS.

Claude Managed Agents on Claude Platform on AWS addresses both wishes. Anthropic calls it the right fit for teams that want the full Claude Platform, with new features typically available the day they launch. Access and billing run through the customer's AWS account, and usage counts toward AWS commitments.

In this option, Anthropic operates the service and processes the data. That separates it from the other way AWS customers can run these agents, Claude Managed Agents for Amazon Bedrock, which AWS operates. The lead should keep the word "typically" in mind when telling her team about launch-day access.